Sometime last weekend, three supplier notes vanished from a florist's ordering agent. Both agent runs and a cleanup script touch those notes. The developer's first idea is to pull the entire change history and sift it in a spreadsheet.

Filters on ListMemoryVersions in Claude Managed Agents do the sifting. That endpoint lists memory versions, the immutable snapshots of each change in a memory store. It narrows by `session_id`, by `api_key_id`, by `operation` (`created`, `modified` or `deleted`), and by time with `created_at_gte` and `created_at_lte`.

```http
GET /v1/memory_stores/{memory_store_id}/memory_versions?operation=deleted&created_at_gte={start}&created_at_lte={end}
```

Filtering on `api_key_id` checks a particular API key, and `session_id` checks a particular session. Being a beta memory store call, it needs `anthropic-beta: agent-memory-2026-07-22`; sending `managed-agents-2026-04-01` alongside it returns a 400.